**Worked example: mapping a simulation workflow onto MCP Scientific Computing topics**

An engineer wants an agent to run a solver through a Model Context Protocol (MCP) server. Each stage raises a question that the MCP Scientific Computing Interest Group, the community group for scientific and engineering use cases, either covers or shares with a working group (WG).

**Finding the server.** If the solver is shared scientific software, publishing and discovering its server intersects with registry metadata, which links the topic to the Registry WG.

**Choosing a tool.** Scientific servers often expose large, hierarchical tool surfaces. These motivate organization beyond a flat list, and the related group is the Progressive Disclosure WG.

**Supplying inputs.** The run needs a mesh file and an input dataset. Mesh and geometry files, input datasets and other large files are the reason the File Uploads WG is a related group.

**Running the job.** The solver is submitted as a batch job on a high-performance computing (HPC) system. Long-running computation is in scope, including how it maps onto MCP's tasks architecture for asynchronous execution, progress and cancellation. Tasks are the foundation for such workflows, so the Tasks and Events WG is related.

**Handling output.** The result is a tensor too large for a model's context. The group covers how arrays, tensors, tabular data and oversized datasets are conveyed, including how such a payload is referenced and passed to tools.

**Repeating the result.** A colleague later wants the same answer. Reproducibility and provenance are in scope, meaning capture of the parameters, software and solver versions, and other inputs needed to reproduce a result obtained through MCP.